Three things can end a ban or restriction that's open on a Claude API user profile: its `expires_at` time passes, Anthropic resolves it, or the profile is deleted. Only the first two are tied to a webhook. In the organization webhooks beta, they are the triggers of `user_profile.enforcement_action_resolved`, an event type that Anthropic doesn't currently send. Deletion of the profile ends every open action on it and produces no event of that type.